An administrator at an insurance firm had model overrides working from a lower-ranked Claude Code policy. Then the central team added a list of permitted models to the top-ranked policy, and the overrides stopped applying, though nobody had touched them.

The firm uses the managed setting `managedSourcesBehavior: "merge"` (Claude Code v2.1.242 or later), which combines every admin source. Under merging, `modelOverrides` pairs with `availableModels`. Claude Code normally takes `modelOverrides` from the highest source that sets it. The exception arises when a higher source sets `availableModels` without `modelOverrides`: Claude Code then ignores `modelOverrides` from every source.

That exception describes what happened here. To restore the overrides, the central team adds `modelOverrides` to the same higher source that sets `availableModels`, so the two keys arrive together.